**Directory sync and admin overrides**

Directory sync in Claude for Government was updated in release 2026.11.02.1 so that a seat tier or role set by an admin against a group mapping usually returns to the mapped value sooner. A primary owner role is the exception. If the mapped seat tier has no free seat, the member stays on the tier the admin set, and a member waiting for a seat can take the seat they left.